**A colleague thinks Claude Fable 5.2 quietly discards mismatched thinking blocks unless you opt into strict errors. Is that the right way round?**

It's reversed. `prefix_mismatch_behavior` decides what happens when a request sends back thinking blocks after `system`, `tools` or earlier messages were edited. On Claude Fable 5.2 the default is `"error"`, which returns a 400 error. Discarding is the opt-in: set `thinking.block_binding.prefix_mismatch_behavior` to `"drop_block"` and include `thinking-binding-controls-2026-08-01` in the `anthropic-beta` header.

Those are the two production choices. Use `"drop_block"` only as a stopgap while you fix the conversation edits, because dropping thinking blocks can raise output tokens. Keep `"error"` when a mismatch can only mean a bug in your code.